**Seeing the moment Claude Code hooks begin to run**

Hooks in Claude Code attach to points in a session, and four groups of those points produce a telemetry record when hooks start. Session and model points are `SessionStart`, `Setup`, `PreModelSwitch`, and `PostModelSwitch`. Subagent and task points are `SubagentStart`, `SubagentStop`, `TaskCreated`, `TaskCompleted`, and `TeammateIdle`. Prompt and turn points are `UserPromptSubmit`, `UserPromptExpansion`, `PreSkillShellCommand`, and `Stop`. Tool-call points are `PreToolUse`, `PostToolUse`, `PostToolUseFailure`, `PostToolBatch`, `PermissionRequest`, and `PermissionDenied`. As soon as at least one hook begins executing for one of them, the OpenTelemetry export logs `claude_code.hook_execution_start`.